# Design note: changing a Claude API conversation while it is under way

A coding assistant built on the Claude API holds long sessions. It needs to add instructions as work progresses, adjust effort between easy and hard steps, and sometimes rewrite earlier turns. Each need meets a different Claude Platform feature.

**Adding instructions.** Mid-conversation system messages let the application append a system message partway through a conversation. Model acceptance is a condition, so we confirm it for the model we deploy. Turn-scoped messages are a variant that sits behind its own beta header. We also review the documented effect on the prompt cache before adopting either form.

**Adjusting effort.** The effort parameter has levels that balance cost against quality, and it interacts with thinking. Two methods exist for changing it mid-conversation. The feature we are evaluating is per-message effort, requested by sending a system message together with a beta header. Before building on it we need these answers:

1. Where in the conversation must the message go?
2. At what point does the change take effect, and how long does it hold?
3. Which errors and restrictions apply?
4. Are our platform and our model among those supported?

**Rewriting history.** Preserved thinking includes prefix checks, which examine certain edits to earlier conversation turns on certain models. The result of a failed check isn't uniform: it depends on the model, and there are two outcomes. If the assistant may switch between models, its handling code should cover both. We will list the edits it makes to earlier turns and compare them with the edits that are checked.